Shift schedules for a hospital cafeteria come from a Python script that allots Claude Opus 4.6 exactly 10,000 tokens to work through the constraints. Its maintainer changes only the model ID to `claude-opus-5-6`, leaving `thinking={"type": "enabled", "budget_tokens": 10000}` in place, and the Messages API answers with a 400 error:

```text
"thinking.type.enabled" is not supported for this model. Use "thinking.type.adaptive" and "output_config.effort" to control thinking behavior.
```

That token allotment is a thinking budget, a setting used on models such as Claude Opus 4.6, 4.5 and 4.1. Claude Opus 5.6 rejects any request shaped like `thinking: {"type": "enabled", "budget_tokens": N}`. The message names the replacement: set the thinking type to `"adaptive"`, drop `budget_tokens`, and control how much the model thinks with an effort level in `output_config`, starting at `medium`.